The value `anthropicAws` is what an administrator puts in `inferenceProvider`, together with the keys `inferenceAnthropicAwsRegion` and `inferenceAnthropicAwsWorkspaceId`, in a third-party (3P) deployment of Claude Desktop. This combination was introduced on 2026-12-10 with v19.9903.0. Setting the three keys makes the app use Claude Platform on AWS as its inference provider.